# Lecture notes: who controls the status line, the Messages API or Managed Agents

A developer who wants to show an agent's activity has two Claude Platform products to consider, and they expose progress differently.

**The Messages API.** Supported models, Claude Fable 5.2 and Claude Sonnet 5.5 among them, write progress updates: brief notes between tool calls that tell a watcher what was found and what comes next. A request makes the notes readable by setting `thinking.display` to `"updates"` and sending the beta `thinking-display-updates-2026-08-18`.

The app can also act when the notes dry up. Asking for updates in the system prompt comes first. Should a turn fall silent despite that instruction, the app tallies the tool-calling steps that produced no update and sends a turn-scoped system message asking Claude to write one.

**Claude Managed Agents.** The display setting does not exist here. It is a value inside `thinking`, and an agent has no `thinking` field, so `"updates"` cannot be set. The way to follow a managed agent's progress is through session events.

| Question | Messages API | Managed Agents |
| --- | --- | --- |
| Can `thinking.display` be set to `"updates"`? | Yes, in beta on select models | No |
| How is progress followed? | Thinking blocks that have text | Session events |

**Data handling.** Progress updates are eligible for zero data retention. The endpoint that this status applies to is `/v1/messages` when it is used with `thinking`, and Covered Models carry restrictions.

**Review question.** A team wants per-step status lines taken from Claude's own progress updates, with reasoning hidden. Which product supports the setting? Only the Messages API does.